**Is `not_captured` just the Compliance API's way of saying the recording failed?**

The name suggests that, but its meaning is wider. In a local session transcript, `provenance.reason` of `not_captured` on a `content_unavailable` message says only that no content is available for the turn. Content that Anthropic's data-handling policies withhold from the Compliance API is reported with this same reason. That holds for individual turns too: a session can be otherwise captured while certain turns are unavailable on those grounds.

The value is therefore no proof that a record was never stored. An unusable customer-managed encryption key is the one exception to this reporting, and it makes the messages endpoint return 503 Service Unavailable instead.